Vets at a small-animal clinic want discharge notes in one fixed layout, and the developer of their practice software has written the rules in a loose `notes.txt`. Agent Skills, reusable instruction packages that Claude loads when relevant, suit this job, but each Skill needs a file named `SKILL.md`. The file begins with YAML frontmatter between two `---` lines, holding the two mandatory fields, `name` and `description`. A Markdown body comes next. The template gives it a title, an `## Instructions` section with clear step-by-step guidance, and an `## Examples` section with concrete uses.

```markdown
---
name: discharge-notes
description: Writes pet discharge notes. Use when a vet asks for take-home care instructions.
---

# Discharge Notes

## Instructions
1. Summarize the visit.
2. List home care steps.
3. Give the follow-up date.

## Examples
"Write discharge notes for a cat after a dental cleaning."
```